# Specification: a computer use controller as a state machine

This specification covers an application that handles `computer_toolset_20260801` calls itself on the Claude Messages API. A member tool is one action of the toolset, such as `left_click`, and a batch is several member calls in one response.

**START.** Send the toolset in `tools` with a prompt that needs the desktop. Go to READ.

**READ.** Claude has assessed whether acting on the desktop helps.
- If `stop_reason` is `tool_use`, member calls are waiting, so go to RUN.
- If Claude returned a text response to the user, it considers the task complete, so go to DONE.

**RUN.** Visit every `tool_use` block in order. If the product asks a person to confirm consequential actions, ask before each block runs. A batch can finish a multistep action inside one turn, so a check placed between turns can come too late. Go to REPLY.

**REPLY.** Build one new `user` message with a `tool_result` for each `tool_use` block. Link each pair through `tool_use_id` and copy the block's `toolset_name` onto the result. Call the API and return to READ.

**DONE.** Show the text to the user.

These states cover the four steps of computer use: supply the tool and prompt, receive member calls, run them and return results, and let Claude continue until it finishes. The third and fourth steps repeat with no user input and are called the agent loop.

Two faults in REPLY cause a rejected request:

| Fault | Outcome |
|---|---|
| A member result omits `"toolset_name": "computer"` or names a different toolset from its call | Rejected |
| Any block in the batch has no result | Rejected with `invalid_request_error` |

A controller that reads only the first `tool_use` block commits the second fault, and it fails on its next API call.